**Surely `docker compose up` behaves the same in any shell? A teammate stopped me from running it on our self-hosted Managed Agents host while we were troubleshooting risk detection.**

Your teammate was right to check, because two conditions apply before you run that command against a self-hosted Managed Agents server on Docker Compose.

First, the terminal has to be clean. Run `docker compose up` only where no `ANTHROPIC_`, `CMA_`, `SSL_CERT_`, or proxy variables are set. If your shell exports any of them, unset them or switch to a terminal that doesn't have them.

Second, match the way the stack was originally started. If it was started with a `COMPOSE_FILE` value, use that same value. If it was started with `-f` options, pass the same `-f` options again.